Remaining time-to-live does not keep a cached MCP response fresh once the server reports a change. Under the 2026-07-28 Model Context Protocol specification, a relevant notification makes the entry stale immediately, even if `ttlMs` has not elapsed. A client holding a `tools/list` result drops it on receiving `notifications/tools/list_changed`. A client holding a `resources/read` result invalidates it when the resource itself, or a sub-resource of it, is reported through `notifications/resources/updated`.